Rafael, a records manager at a home nursing agency, keeps a spreadsheet of every document the company relied on when its primary owner turned on HIPAA settings for Claude. Two rows are guesses: which agreement was accepted, and which setup guide was current that day.

The Compliance API can replace both guesses. `GET /v1/compliance/activities` returns an `org_hipaa_self_serve_enabled` activity when a primary owner accepts the Business Associate Agreement (BAA) and enables the HIPAA configuration through the self-serve flow. Three of its fields identify the documents:

- `baa_content_hash` is the hex SHA-256 digest of the accepted BAA.
- `baa_version_label` is that agreement's version label, for example "2026-05-06".
- `setup_guide_content_hash` is the hex SHA-256 digest of the HIPAA setup guide that was current when the configuration was enabled.

Rafael can copy these three values straight into his spreadsheet.